The Meeting SDK iOS 5-Minute Preflight Runbook in the partner-built Zoom plugin for Claude has a fast decision tree with a branch for a UI that loads but cannot join. The runbook traces this symptom to a wrong role, ZAK or password field, or to invalid meeting data. A ZAK is the credential that the runbook lists for host start flows when needed.